Three months after her teams wrote their API standard into instructions for Claude Code, engineering manager Wen has to show leadership whether it paid off. So far she only has anecdotes.

Those instructions form a skill, a folder with a `SKILL.md` file, and two measures apply to a policy skill. The leading indicator is the time from the policy owner approving a policy change to the updated skill merging, which Wen takes from the PR on the skill folder. The lagging indicator is the number of PR review findings that cite the policy. That count should fall toward zero once the skill is applying the policy while the code is written.

A count that doesn't fall has two possible causes: either the skill isn't triggering, or its text has drifted from the official policy. Wen checks the first by phrasing the task in different ways and compares the texts for the second.